Priyanka, a graduate student in ecology, batches literature summaries through Claude Code with the Python Agent SDK. Some runs stop because they use up their allowed turns, and others stop on an API error. She would like her script to notice these endings as their own kind of failure and log them separately.

The exception for this is `ResultError`. The Python Agent SDK raises it when the Claude Code process exits because the run ended with an error result message, the message that reports how a run ended. A turn-limit error and an API error are two such cases. `ResultError` requires Python Agent SDK 0.2.140 or later, so she checks her installed `claude-agent-sdk` version before relying on it.

```python
async def main():
    try:
        async for message in query(prompt="Summarize these papers"):
            print(message)
    except ResultError as e:
        print("Run ended with an error result:", e.subtype)
```